**Design note: the input documents set the ceiling on sub-agent extraction**

The question in the Claude Cookbook recipe "Using Haiku as a sub-agent" has two halves: how Apple's net sales changed from quarter to quarter in the 2023 financial year, and what the key contributors were. Claude Haiku 5.5 sub-agents extract information from the quarterly PDFs before Claude Opus 5.5 composes the response.

The sample extractions follow a common numbered outline in Markdown: Document Identification, Total Net Sales for the Quarter, Net Sales by Category, Net Sales by Reportable Segment, Key Contributors to Changes in Net Sales, and Supplementary Context. A shared outline makes it easy to see which headings a document could fill.

For Q3 FY2023 the sales headings were filled with figures, and the contributors heading was not. That PDF contained only the condensed consolidated statements of operations, the balance sheets and the cash flows. It had no Management's Discussion and Analysis (MD&A), a section where management typically explains what drove changes in sales. Haiku 5.5 wrote "Not reported in this document" under the contributors heading and used the same phrase for forward-looking commentary, product launches or guidance. It added that identifying the specific drivers would require the full Form 10-Q or the earnings release commentary.

A limit of time period appears in the Q2 FY2023 extraction. There Haiku 5.5 noted that its document was not a full-year 10-K, offered quarterly and six-month year-to-date data only, and held no Q4 FY2023 figures.

A developer adapting the recipe should match the document list to the question. Financial statements supply the amounts, while management's explanation of causes needs the filing or commentary that contains it.